**Q: What's the loop structure for handling events from Claude's streaming tool runner in Go, including a line break when each message ends?**

Use two `range` loops and a type switch. After creating the beta tool runner with `client.Beta.Messages.NewToolRunnerStreaming`, range over `runner.AllStreaming(ctx)` for one event stream per API call, then range over that stream. Both levels yield an `err` to check.

```go
for events, err := range runner.AllStreaming(ctx) {
	if err != nil {
		log.Fatal(err)
	}
	for event, err := range events {
		if err != nil {
			log.Fatal(err)
		}
		switch eventVariant := event.AsAny().(type) {
		case anthropic.BetaRawContentBlockDeltaEvent:
			switch deltaVariant := eventVariant.Delta.AsAny().(type) {
			case anthropic.BetaTextDelta:
				fmt.Print(deltaVariant.Text)
			case anthropic.BetaInputJSONDelta:
				fmt.Print(deltaVariant.PartialJSON)
			}
		case anthropic.BetaRawMessageStopEvent:
			fmt.Println()
		}
	}
}
```

`event.AsAny()` exposes the concrete event type. Content block delta events need a second switch on `eventVariant.Delta.AsAny()`, and the `BetaRawMessageStopEvent` case is where the newline gets printed.